To decide which features a telehealth triage app may use, one team wrote a test script. It tries each Claude API feature from their HIPAA-enabled organization and marks the feature approved whenever no error comes back.

The script can approve features that aren't covered. A HIPAA-enabled organization can receive a 400 `invalid_request_error` that names features not eligible under HIPAA readiness, but a request that succeeds isn't proof of coverage. The error must not be relied on to catch uncovered features.

Coverage has to be checked before any protected health information (PHI) is sent. The signed Business Associate Agreement (BAA) is the official source of truth. Alongside it, the team reads the HIPAA Implementation Guide at `trust.anthropic.com/resources`, Anthropic's feature eligibility table, and the PHI handling guidelines, and builds its approved list from those documents.